A developer at a brewery-management startup generates webhook handler names with a loop: every Claude Managed Agents resource crossed with "created," "archived" and "deleted." Several of the generated handlers never run.

Webhook `data.type` values take the form `resource.event`, and the eight prefixes are `session`, `vault`, `vault_credential`, `agent`, `deployment`, `deployment_run`, `environment` and `memory_store`. They do not share one event set. The loop is right for six of them: vaults, vault credentials, agents, deployments, environments and memory stores each have `.created`, `.archived` and `.deleted`.

The other two need their own lists. `deployment_run` has `.started`, `.succeeded` and `.failed`. `session` has `.deleted` and `.updated` along with status, thread, budget and outcome types such as `session.status_idled`. Webhook types are also a separate namespace from SSE stream event types like `session.status_idle`, so stream constants should not be reused in webhook handlers.